Two colleagues at a surf-forecast app are describing the same job in different words. One pressed **Add key** and **Verify** in the Claude Console during a walkthrough; the other is writing Python and wonders whether those buttons did something her script still lacks.

They match one to one. For customer-managed encryption keys (CMEK) on Claude Platform, **Add key** creates an external key, which the Admin API does with `external_keys.create`. **Verify** validates it, which is `external_keys.validate`. With an `org:admin` access token and an AWS KMS key, the Python SDK version of both buttons is:

```python
import anthropic

client = anthropic.Anthropic()

# Add key
external_key = client.organization.external_keys.create(
    display_name="<friendly-name>",
    geo="us",
    provider_config={"type": "aws", "kms_arn": "<key-arn>"},
)

# Verify
validation = client.organization.external_keys.validate(external_key.id)
```

Attaching the key to a workspace is a further step, and it can't be undone.